**Writing an internal runbook for EFS on Agent Platform. What should I cite for how Transcripts and Safety Cases work, and for storage and keys?**

Use what your Anthropic account team tells you. Anthropic's other documentation pages on Enterprise Frontier Safeguards (EFS) describe the Claude Console, so they aren't written for a deployment on Google Cloud's Agent Platform. For EFS on that platform, which is in beta, direct your questions about storage, keys, Transcripts and Safety Cases to the account team. The same team supplies access and the setup guide. If you have no account team, the Anthropic sales team is the contact.